Data retention of 30 days is a requirement for using Fable 5/5.1/5.2 and Mythos 5/5.1/5.2 through the Claude API. If the organization or workspace is set to zero data retention (ZDR), or to any retention below 30 days, every request to these models returns `400 invalid_request_error`, even with a perfectly valid payload. The message reads: "In order to access this model, your organization or workspace must have data retention enabled." ZDR is possible with these models only if Anthropic expressly authorizes it. Check the retention configuration before debugging the request body.